The on-call engineer for a chain of climbing gyms would like her pager to go off when the early-morning membership digest fails to launch, before the front desks start calling.

Self-hosted Claude Managed Agents ships an alert rule for this. `CMAScheduledRunsMissed` fires when a run of a scheduled deployment (an agent started at set times) starts no session. Setup happens in order:

1. Send the server's metrics to Prometheus.
2. Load the `CMAScheduledRunsMissed` rule from `monitoring/prometheus-alerts.yaml` in the release's archive.

When the alert fires, she looks for `deployment_id` in the server's log to learn which scheduled deployment is affected. Skipped runs can be found by searching the log for this text:

```
skipped a deployment's scheduled runs
```

A run whose session started and then hit a failed model call still counts as a success, so she reads the session history for that case.